Analysts who have not connected a data warehouse to Claude still have two ways to work. One is to bring the data in by hand, pasting SQL results or uploading CSV/Excel files for analysis and visualization. The other is to have Claude write the SQL, run it manually, and hand the results back for Claude to analyze. Both routes are supported by the Data Analyst plugin, which Anthropic publishes in anthropics/knowledge-work-plugins.